A university department made the campus login mandatory for its Claude users on a Friday, and some lecturers could not get in over the weekend. Helen, the identity engineer, wonders which login system their email domain pointed to at the moment the rule changed, since the setup has been edited again since.

The answer is in the Claude Compliance API activity feed, `GET /v1/compliance/activities`. The `org_domain_sso_enforcement_updated` activity records a change to a verified domain's single sign-on requirement, and it has an optional `idp_connection_ids` array of strings. The array lists the identity provider connections, with IDs like "idpc_01Ab...", that the domain routes to at the time of the change. They appear in the order they were added to the domain.

An empty array means that the domain routed to no connection at that time. Because the field is optional, Helen may also find it absent from a record.